"I typed 25 for the spending ceiling, so why is the limit so tiny?" asks the developer of a patent-landscape research tool, who meant twenty-five dollars per run.

The cause is the unit. In Claude Managed Agents (beta, header `anthropic-beta: managed-agents-2026-04-01`), the optional `budget` field of a CreateSession request is a hard cap on the session's list-priced spend, and its `amount` is an integer string counted in cents. So `"25"` means 25 cents, `"500"` means $5 and `"2500"` means $25. The corrected body is:

```json
{
  "agent": "agent_abc123",
  "environment_id": "env_abc123",
  "budget": {
    "type": "limit",
    "max_list_cost": { "amount": "2500", "currency": "USD" }
  }
}
```

`USD` is the only currency accepted. The budget has to be set at creation: a session update can later change or remove it, but cannot add one to a session that started without it.